Staging releases for a surf forecast website are done by hand, and the site's one developer wants an assistant that can be told to ship a branch. Step one is defining that assistant.

In Claude Managed Agents (beta, header `managed-agents-2026-04-01`), the Anthropic Python SDK creates an agent from a name, a model and a list of tools:

```python
from anthropic import Anthropic

client = Anthropic()

agent = client.beta.agents.create(
    name="Release Agent",
    model="claude-opus-5-6",
    tools=[{
        "type": "custom",
        "name": "deploy",
        "description": "Deploy a Git branch to staging",
        "input_schema": {
            "type": "object",
            "properties": {"branch": {"type": "string", "description": "Branch name"}},
            "required": ["branch"],
        },
    }],
)
print(agent.id)
```

Here `deploy` is a custom tool, which the developer's own code will run. The printed ID begins with `agent_`. The developer keeps it, because the next step is to create a session for that agent.